The Connectors collection in the Claude Help Center is about connecting Claude to the tools and data sources a team already uses. It is divided into three groups of articles. Pre-Built Connectors and Custom Connectors each cover one of the two kinds of connector that the collection names, and General holds guidance on connectors overall. The collection lists 17 articles: 8 under General, 8 under Pre-Built Connectors and 1 under Custom Connectors.